Before shutting down his old account, Dmitri, a backend developer, went hunting for the page where he could stop his monthly payment. He pays for Claude Max himself, bought directly from Anthropic, not through a mobile app, and his employer now gives him a seat on its Claude Team plan under the same email address.

He can skip that step. When he closes the personal account with "Start fresh," the choice that moves no work into the organization, a paid plan bought directly from Anthropic is canceled for him, and he gets a prorated refund. He finds it from his organization account under Settings > Account > Close your personal account.

This automatic cancellation applies only to direct purchases; plans bought through Google Play or the Apple App Store work differently. Closing the account can't be undone.